The Agent object in Claude Managed Agents holds five kinds of configuration: model, system prompt, tools, MCP servers and skills. Together they define the agent's capabilities and persona. The object is persisted and versioned, and sessions reference it by ID. A session is allowed to override `model`, `system` or `tools`, and such an override is limited to that one session.